**Which key works for writing project tags? I assumed any Anthropic API key would do.**

That assumption is wrong for this endpoint. Update Project Tags in the Claude Admin API (`POST /v1/organizations/apps/projects/{claude_project_id}/tags`) accepts an organization-level Admin API key, and that key must carry the `write:project_tags` scope. Check both things: that the key is an Admin API key at the organization level, and that the scope is on it.

In curl, the key can be passed as `-H "Authorization: Bearer $ANTHROPIC_API_KEY"`. The project tags API is in beta for eligible Claude Enterprise organizations, so the request also needs `anthropic-beta: ce-project-tags-2026-10-09`.